**Why `stdout` is missing after code that searched the web**

If Python run through Claude's code execution tool called the web search tool, the Messages API response has no readable `stdout` for that run. Standard output arrives encrypted in a string field called `encrypted_stdout`. The other fields match the ordinary result: `stderr`, a numeric `return_code`, and `content` listing `code_execution_output` blocks with their `file_id` values. A client that expected `code_execution_result` will see a different type in this case, namely `encrypted_code_execution_result`.